A solo advisor finishes her last meeting at five and still faces the after-work: writing to each client, bringing their records up to date and running the usual checks. She would like help with the writing, but she wants to see everything before it counts as done.

In Claude for Financial Advisors, from Anthropic, Claude drafts three kinds of items: follow-ups, CRM updates and compliance checks. They arrive as drafts, and the advisor reviews and approves them. So her evening task changes from composing each item by hand to reading what Claude prepared and deciding whether to approve it. This matches a control that Anthropic lists for the offering, advisor approval on every action. The on-demand webinar "Inside Claude for Financial Advisors" explains how these items get drafted for review.